**Does agent tracing follow Messages tracing everywhere?**

*Messages API tracing works on every platform, so I assume Managed Agents sessions get OpenTelemetry spans everywhere too. Correct?*

That assumption doesn't hold. OpenTelemetry tracing of Managed Agents is listed for exactly three platforms: the Claude API, Claude Platform on AWS, and Claude Models on Google Cloud (Anthropic managed). All models are supported on those three. The remaining four platforms, which are Amazon Bedrock, Amazon Bedrock (bedrock-runtime), Claude Models on Google Cloud (Google managed), and Microsoft Foundry, list the Messages API as their only API with OpenTelemetry support. If you want session spans such as `anthropic.session.turn`, which records one agent turn, build on one of the three.